The lead of a market research team wants a weekly tally of how often her assistant searched the web or fetched pages, and her developer has been guessing from the wording of the answers. The Claude Messages API (`POST /v1/messages`) reports these numbers itself. Inside the response's `usage` object is a `server_tool_use` object with two counts, `web_fetch_requests` and `web_search_requests`.

Anthropic's example response shows two fetch requests and no search requests:

```json
"server_tool_use": {
  "web_fetch_requests": 2,
  "web_search_requests": 0
}
```

The developer can read `usage.server_tool_use.web_fetch_requests` and `usage.server_tool_use.web_search_requests` from each response and add them up over the week. If the same report also tracks tokens, he should expect that `usage.output_tokens` can be larger than `max_tokens` on requests that use server tools, because such a request can call the model more than once.